Streaming, at a model gateway used by self-hosted Claude Managed Agents, means passing on a model's streamed reply as it arrives. The gateway is the service you run between the server and the model. When it doesn't forward streamed replies this way, long replies can fail. Set the behavior up on the gateway first, and restart your servers with the new inference settings afterward.